**Claude API prompt caching: which comes first in the cached prefix, system prompt or tools?**

Tools. The Claude API assembles cache prefixes as `tools` first, `system` second and `messages` last. A cache prefix is the stretch of the prompt from its beginning up to a block marked with `cache_control`.

The three levels form a hierarchy, with each one built on top of those before it. A prefix that ends in `system` includes your tool definitions, and a prefix that ends in `messages` includes both the tool definitions and the system prompt. Keep this sequence in mind when you work out what sits ahead of a given breakpoint.